CORS configuration is the second option that the `build-zoom-video-sdk-app` skill, in the partner-built Zoom plugin for Claude, gives for exposing a Zoom Video SDK signature endpoint; the first and recommended option is a same-origin proxy. The example uses the `cors` package on an Express.js backend, and the app's own domain replaces `https://your-domain.com`. The skill adds a warning that browsers block mixed content, meaning an HTTPS page calling an HTTP API.

```javascript
// Express.js backend
const cors = require('cors');
app.use(cors({
  origin: ['https://your-domain.com'],
  credentials: true
}));
```